Eight fields describe an artifact version in the Claude Compliance API. Two are identifiers for the artifact and the version (`id`, `version_id`), two give its type and title (`artifact_type`, `title`), one names its chat (`claude_chat_id`), one records when the version was created (`created_at`), and two give the content's hash and size (`md5`, `size_bytes`). None of them holds the artifact body itself, because the object is limited to metadata. That object is named `ArtifactRetrieveResponse`.